**Q: I told Claude Opus 4.6 to stop using Inter in the landing pages it builds. Is banning one font enough to get interesting typography?**

Anthropic's sample `<frontend_aesthetics>` system prompt, a snippet for encouraging better frontend design, goes further than a single ban. It asks for fonts that are beautiful, unique and interesting, and it lists Inter, Roboto, Arial and system fonts as overused families to avoid. It also anticipates the model settling on another common pick:

```text
Vary between light and dark themes, different fonts, different aesthetics. You
still tend to converge on common choices (Space Grotesk, for example) across
generations. Avoid this: it is critical that you think outside the box!
```

Follow the same pattern in your prompt: rule out the overused families, ask positively for distinctive type, and request variety in fonts, aesthetics, and light and dark themes.